The parent organization is the top-level container of a Claude Enterprise tenant, and it centralizes identity. Each tenant has exactly one. Linked to it are organizations of two kinds. In claude.ai organizations, users chat and store content. In Claude Console organizations, users manage Claude API workloads. The Compliance API refers to both kinds as linked organizations when describing what a key covering the parent can reach.